Yuki, a frontend developer, keeps a notebook of the exact code revision of each Claude Code add-on she reads, worried that the author might push something different just before she installs it.

For plugins from the `claude-community` marketplace, a community-tier catalog that Claude Code fetches plugins from, commit pinning addresses that worry. The catalog pins nearly every entry to a commit SHA, the identifier of one specific commit. Where a plugin is pinned, Claude Code refuses to install a different commit.

Two limits remain. The pinning covers nearly every entry, so some entries can be unpinned. A pin also fixes which commit gets installed without telling her what the code does, so Yuki still reviews the plugin first. Separately, when auto-update is on for a marketplace, Claude Code updates its plugins in the background, and the files she reviewed can change on disk.